Use cheaper models in production to save money, and put investment into development: this rule for dividing AI spending belongs to Mikhail Parakhin, Chief Technology Officer of Shopify. He stated it in a conversation that also covered a prediction system Shopify built so that its merchants could be more successful. The conversation is Parakhin's episode of Office Hours with Boris Cherny on claude.com.